The vendor-agreement-review skill in Anthropic's commercial-legal plugin assigns a gap type to every contract term that deviates from the team playbook, the team's recorded negotiating positions. There are five types, and they appear in the finding template for Step 3 (Term-by-term comparison) on this line:

```markdown
**Gap:** [Missing term | Weaker than standard | Weaker than fallback | Non-standard structure | Unacceptable]
```